**An agent session needs a memory store: which environment?**

Pick a cloud environment for any Claude Managed Agents session that will use a memory store on Claude Models on Google Cloud (Anthropic managed). The reason is a platform restriction on the other option. Sessions in self-hosted sandboxes have no memory store support on this offering. Memory stores, cloud sandboxes, and self-hosted sandboxes are all in beta there.